**Q: I keep seeing "open" applied to both calls and scripts in Claude Managed Agents async tools. I'd have thought a script is closed once its last line runs. Is it?**

Not necessarily. With async tools (beta), the agent writes short scripts that call its tools, and "open" has a separate definition for each. A call is open until it has a result. A script stays open until one of two things happens: the server ends it, or its code has completed and none of its calls is open. So a script whose code has finished still counts as open if a call it made has no result yet, unless the server has ended that script.